**`/goal` (Claude Code)**

The `/goal` command in Claude Code sets a condition for the work. After every turn, a separate model checks that condition against the conversation, and Claude keeps going until it is met.

```text
/goal all tests in tests/auth pass and lint is clean
```

You rarely need it while you are in the session yourself. Its value is in long background runs, where Claude sometimes ends a turn with a progress summary even though items are still open; the goal sends Claude back to them.